Anthropic's pptx skill, the PowerPoint instructions for Claude in the anthropics/skills repository, offers ten named color palettes as inspiration. Each has three colors: a primary, a secondary and an accent. The palettes are Midnight Executive, Forest & Moss, Coral Energy, Warm Terracotta, Ocean Gradient, Charcoal Minimal, Teal Trust, Berry & Cream, Sage Calm and Cherry Bold. Midnight Executive, the first listed, uses the hex colors `1E2761` (navy) as primary, `CADCFC` (ice blue) as secondary and `FFFFFF` (white) as accent.